A long refactoring job kept Tomasz busy across several days. He had launched Claude Code with a file of style rules on Monday, and he kept a sticky note reminding himself to retype that launch option each morning so the rules would survive.

The note is unnecessary until the conversation is compacted. By default, Claude Code records the system prompt, flag text included, on a conversation's first request. Every later request uses that recorded prompt up to compaction, even after he returns with `--resume` or `--continue`.

```bash
# Monday
claude --append-system-prompt-file ./style-rules.txt
# Tuesday, same directory
claude --continue
```

Tuesday's requests still carry Monday's rules. After compaction, the flags of the latest launch take effect, so repeating the flag keeps his rules beyond that point. This reuse depends on recording being on: it is off in bare mode outside cloud sessions, and before v2.1.265 a system prompt flag disabled it, unless `--system-prompt-snapshot on` was passed.